A podcast production assistant lets Claude call tools on a local Model Context Protocol (MCP) server. One tool answers with a resource link instead of text. The developer expected an exception and added a handler for it, yet the handler never fires.

This is how the Anthropic TypeScript SDK treats tools converted by `mcpTools()`, the beta helper from `@anthropic-ai/sdk/helpers/beta/mcp`. When such a tool returns a value that the Claude API doesn't support, such as a resource link or an unsupported MIME type, `toolRunner()` sends Claude a tool result with `is_error: true`. It does so instead of throwing `UnsupportedMCPValueError`. The runner, called as `anthropic.beta.messages.toolRunner()`, is the method that executes tools and hands their results to the model.

The exception belongs to two other helpers: `mcpMessages()` and `mcpResourceToContent()` throw `UnsupportedMCPValueError` for the same kinds of value. A handler for that error should wrap those conversion calls.